Five downloads a minute is the most that an organization can make of Anthropic's zero data retention (ZDR) eligibility list on the Claude API, under the `platform-efs-attestation-2026-11-05` beta. Going past that brings a 60-second wait, signaled by a 429 error. A credential below the required developer role is refused on either request, whether listing versions or downloading one, with a 403. Simply retrying is the response to a 503 on either of them. Looking up the newest version again and passing its ID is the response when a download returns 404.